How do product companies use Claude Opus 4.6 in production to build sophisticated, complex AI experiences? Anthropic addresses that question through two of them, Shortcut and Hex, whose product builders have gone deep on the model. Their accounts appear in an on-demand webinar titled "Building Products on Claude Opus 4.6 — A Customer Success Story with Shortcut and Hex."